# Checklist for an analyst's review session with the `ant` CLI

Use this list on Claude Platform when you sit down at your own computer to read the messages flagged in a Safety Case, a case that Anthropic sends your organization to investigate. The reads go through the Safety Cases API, which is in beta and belongs to the Compliance API.

**Before you start**

- [ ] Confirm that you hold the admin role in your Claude Console organization. An access token with the `flagged_messages:read` scope requires it.
- [ ] Write down which CLI profile is active now, so that you can return to it later.
- [ ] Pause other work on this computer that relies on the active profile. Sign-in replaces that profile for every client on the machine, and the new token can do nothing except read flagged messages, so other requests that use it fail.
- [ ] Unset `ANTHROPIC_API_KEY`, `ANTHROPIC_AUTH_TOKEN`, and any other variable that overrides the token. The CLI and the SDK take the token from your sign-in.

**Sign in**

```bash
ant auth login --profile flagged-messages --scope flagged_messages:read
```

`flagged-messages` is now the active profile. Its token reaches all workspaces in the organization, including when you obtained it for a single workspace, so one sign-in serves Safety Cases from any of them.

**When the reading is done**

- [ ] If you have another profile, log out of this one and then switch back to the profile you noted:

```bash
ant auth logout --profile flagged-messages
```

- [ ] If `flagged-messages` is your only profile, run this command in place of the one above:

```bash
ant auth logout --all
```